An administrator who wants to know which Claude Enterprise rollout decisions deserve extra care at their own company can find out by answering questions on company shape, directory, regulated work and mandate. The result marks the decisions needing more attention, attaches a reason to every flag, and already lists the decisions in the sequence they must be made. The tool that does this is the intake questionnaire in Claude Academy's Claude Enterprise deployment course.